# How to Prepare Human Samples From Several Experiments for QC and Integration

These steps apply the scverse QC guidelines from the single-cell-rna-qc skill, found in the bio-research plugin of Anthropic's knowledge-work-plugins repository, to human single-cell RNA-seq data gathered across more than one batch or experiment.

1. **Confirm the gene name patterns.** For Homo sapiens the guidelines recognize mitochondrial genes by the uppercase prefix `MT-*` and ribosomal genes by `RPL*` and `RPS*`, written entirely in capitals. Hemoglobin genes match `HB*`, and `HBP1` is left out of that group.

2. **Change the patterns if the organism is neither human nor mouse.** In that case, edit the gene name patterns in the skill's script to fit the organism's gene nomenclature. Ensembl or the reference annotation supplies the correct prefixes.

3. **Filter the cells.** The defaults use the median absolute deviation (MAD), a spread measure robust to outliers: 5 MADs for log-transformed count depth, 5 MADs for log-transformed gene counts, and 3 MADs for mitochondrial percentage, together with a hard threshold of 8% mitochondrial content.

4. **Filter the genes.** Remove genes detected in fewer than 20 cells, or fewer than 10 when studying rare populations, since very rare markers may otherwise be lost. According to the guidelines, this step strips out noisy genes, shrinks the dataset and speeds up computation.

5. **Correct batch effects with a separate tool.** The guidelines recommend batch correction when integrating data from multiple batches or experiments. Its purpose is to remove technical batch effects while preserving biology. The skill's workflow does not include it, and the tools named for the job are Harmony, scVI and ComBat.